**Copy work out of Cowork task folders before SSH setup**

Cowork tasks left inactive for more than 30 days can be permanently deleted by a member's computer, by default, after one particular change in a HIPAA organization. Members should first save copies of whatever they need from their Cowork task folders. The change comes up when an Owner prepares Claude Science for SSH, since adding an SSH machine requires it. It is giving Claude Code access to members who lacked it.